**Q: Our CI pipeline keeps a long-lived Claude API key in its secrets store, and I'm tired of rotating it. Can we authenticate some other way?**

Workload Identity Federation (WIF) does this. With WIF, your workloads authenticate to the Claude API using short-lived OpenID Connect (OIDC) tokens issued by an identity provider that you already run. That provider can be AWS IAM, Google Cloud, or any OIDC issuer that complies with the standard. Because the identity comes from your own provider and the tokens are short-lived, you have no static secret to mint, keep in CI, rotate on a schedule, or leak.